Someone who wants Claude's help finding a mental health provider that accepts their insurance can add the Rula Connector, which appears on the Claude marketplace. Emergencies fall outside what this connector is for. For emotional distress or a suicidal crisis, Rula's listing says to call or text 988. For a medical emergency, the number it gives is 911.